Kenji is writing a chat window for a travel agency and wants the agent's reply to appear piece by piece. He needs to know what one piece looks like and whether it requires a new parser.

In the beta Managed Agents Sessions API on the Claude platform, a piece arrives as a `BetaManagedAgentsDeltaContent` object. Its `type` is `"content_delta"`, and its `content` field holds a `BetaManagedAgentsTextBlock`, which has `type: "text"` and a `text` string with a minimum length of 1:

```json
{
  "type": "content_delta",
  "content": { "type": "text", "text": "Your flight" }
}
```

That block is a partial element of the content array, typed like the element itself. It has the same shape that the buffered `agent.message` carries in its content, so Kenji can read the fragment's block the same way he reads a block in the buffered message.